Domain verification is a prerequisite for single sign-on (SSO) in Claude and Claude Console: SSO can't be configured until it is done. Verification takes place at the level of the parent organization, the entity that stores SSO settings for one or more linked Claude or Console organizations. It is also exclusive. After a domain has been verified, no other parent organization can claim that domain.